**Q: To keep my eval's grader quick, I cut every Claude API response to its first few thousand characters, and anything that times out gets a zero. Standard practice, right?**

Both choices distort the scores. A grader has to handle the longest output the model might produce without truncating it, timing out or crashing. Cut the text short and you may drop the part that holds the answer. Size the grader for the longest case so the timeouts don't happen.

When the grader does crash, the fault lies in your scoring code, so the row is recorded as `status: error`. Counting it as a model failure would punish the variant that writes longer outputs for a bug in the harness.